A weather-data startup has a Python endpoint that already accepts the notification that its forecasting-report agent has started. What is missing is the code that collects pending jobs and runs them in `/workspace` on the startup's server.

Claude Managed Agents provides both halves for self-hosted sandboxes, where tools execute on your infrastructure: a poller that claims items from Anthropic's work queue, and `handle_item()`, which services one claimed item. With an `AsyncAnthropic` client authenticated by the environment key:

```python
async def drain() -> None:
    async for work in client.beta.environments.work.poller(
        environment_id=environment_id,
        environment_key=environment_key,
        block_ms=None,
        reclaim_older_than_ms=2000,
        drain=True,
        auto_stop=False,
    ):
        await client.beta.environments.work.worker(workdir="/workspace").handle_item(
            work_id=work.id,
            environment_id=environment_id,
            session_id=work.data.id,
            environment_key=environment_key,
            work_secret=work.secret,
        )
```

Polling is non-blocking and ends on an empty queue. `reclaim_older_than_ms` re-claims items leased to a dead worker, and `auto_stop=False` leaves stopping to `handle_item`. Launch it with `asyncio.create_task(drain())`.